**Our Claude Team access isn't active anymore and we'd like it back. Who can turn it on again, and where?**

An organization owner can do it. When Claude Team plan access is no longer active, the owner resubscribes by going to Organization settings > Billing, the same page where the plan's payment method is updated. If you're a member without the owner role, pass the request to an owner of your organization and point them to that page. Have a credit, debit, or prepaid card available, since those are the payment methods the Team plan accepts.